Since Ravi's platform team routed Claude Code through the company's LLM gateway, developers have complained that a network warning keeps flickering on and off whenever Claude thinks about a hard problem.

The flickering message is the `Waiting for API response` banner, and the remedy is to update Claude Code to v2.1.309 or later. Before that version, the banner appeared after 20 seconds without data on gateway connections. From v2.1.309 it waits 45 seconds on these connections:

* `ANTHROPIC_BASE_URL` set to a host other than the Anthropic API, such as an LLM gateway
* A Claude apps gateway session
* Claude Platform on AWS with `ANTHROPIC_AWS_BASE_URL` set

Ravi's setup points `ANTHROPIC_BASE_URL` at the gateway host, so it matches the first item. Once the developers run v2.1.309 or later, a silence shorter than 45 seconds no longer brings up the banner.